**Estimating the build: how much worker logic is ours to write?**

*Tech lead here. For a webhook-triggered, self-hosted Claude Managed Agents worker in TypeScript, I've drafted tickets for fetching skills, executing tools, and returning results. Sound right?*

All three tickets can close. Given one claimed work item, `handleItem()` in the TypeScript SDK downloads the skills, runs the tool calls, posts the results back, and then returns. Python offers the same method as `handle_item()`, and Go as `HandleItem()`.

Your handler's share is verifying the delivery, reacting to `session.status_run_started`, draining the queue, and passing each claimed item along.

Those tickets come back if you implement your own worker on the Environments Work endpoints. That is what to do on Claude Models on Google Cloud (Anthropic managed), instead of using the CLI or SDK worker. The prebuilt workers are in beta.